Customer-inquiry-intake, the skill in the Claude for Manufacturing plugin that reads customer requests for quotation, requires no connector: a pasted email or an uploaded PDF is enough for it to run. It can also read Microsoft 365 mail, attachments and document libraries, and it can read the plant's ERP system, Oracle NetSuite or Infor M3, for closed-work-order actual cost and quote history. One limit applies to Infor M3, which gives no prior quotes, so on that ERP earlier quotes come from documents only.